**My session create call was rejected over one bad seeded event. If I fix it and resend, will I end up with two sessions?**

No. In Claude Managed Agents, `initial_events` is the optional list of events sent along with a session create request, and its validation is all-or-nothing. One failing event causes the entire request to be rejected, so the first attempt created no session at all. The valid events in that list weren't applied anywhere either, because there was no session to hold them. Correct the offending event and send the complete list again, including the events that were fine the first time. Only that second, successful call produces a session.